# Design note: where to place credentials for Claude Tag

Claude Tag, in beta on Team and Enterprise plans, lets people tag @Claude in Slack to give it work. In a channel, Claude acts under the organization's identity and uses the tools and access an admin set up for that channel. Direct messages and the AI assistant panel are different, because there Claude has the capabilities enabled in the person's own Claude account, such as web search and connected tools. This note concerns the access that the organization configures.

**Channel access is shared access.** Everyone in a channel works with the same Claude. The exchange is visible to all of them, and any of them can steer Claude or pick up where it left off.

**There are three levels, and inheritance runs downward.** Each level inherits both the permissions and the memory of the level above.

| Level | What it covers |
|---|---|
| Organization-wide | Credentials and repositories that apply everywhere Claude Tag is installed |
| Workspace | Every public channel inside a Slack workspace |
| Private channel | Extra credentials or repositories on top of what the workspace grants |

**Consequences for placement.** A repository that should be reachable wherever Claude Tag is installed belongs at the organization-wide level. A connection added at the workspace level reaches all of that workspace's public channels and is inherited by its private channels too. A sensitive connection that should stay with a smaller group belongs at the private channel level. A channel set up for legal work, for instance, keeps its tools and memory separate from an engineering channel.